An in-house Claude Desktop extension that is meant for one organization's members needs a unique `name` value in its `manifest.json` file. Once an administrator on a Team or Enterprise plan submits it, Claude lists it among the organization's connectors and keeps it for that organization alone. Members still have to install it on their own. This way of distributing a company-built local MCP server is the desktop extension upload.